**Decision guide: is a system connected? (estate-and-tax-brief skill)**

The estate-and-tax-brief skill in Anthropic's Claude for Financial Advisors plugin tells Claude to look for a system's tools before trusting the connector registry, `ListConnectors`. When a system's tools aren't in Claude's own tool list, the place to look is `ToolSearch`, searched by the system's own name.

*`ListConnectors` comes back empty.* The status is unknown. The skill warns that the tool can answer "No installed connectors found" in a session with several live, working connectors, and that in some clients it renders a user-facing card and returns no data. An empty result never means "nothing is connected".

*An entry shows `connected: true` with `enabledInChat: false`.* The connector is authenticated but switched off for this chat. Claude is to tell the advisor they can enable it there, and not report it as unconnected. The field to read is `enabledInChat`, not `connected`.

*`connected` is missing or `null`.* This is unknown, not disconnected.

*No tools were found for the CRM or the estate platform.* The CRM, estate-plan and tax reads are still dispatched to `claude-for-financial-advisors:source-extract` subagents, and each affected part of the brief is written from its read's `NOT CONNECTED` return, never from the search.

*No tools were found for a Step 4 platform.* A custodian, portfolio or alternatives platform gets a read only where its tools were found, so none is sent.

*Only one system is connected.* Subagent dispatch still applies. The skill's greater reason is uniformity: every read returns as an uninterpreted block from one system, with a status that means one thing.